**Reviewing a teammate's PR: our Claude Sonnet 5 medicine prompt gives reasons for trusting the label, but the new Claude Sonnet 4.6 one jumps straight to web search. Should I flag it?**

No, that's how the two medication dosing blocks (`<medical_guidance>` system prompt sections) are written. The Claude Sonnet 4.6 and Claude Haiku 4.5 versions omit the rationale and open with the web search rule.

The block that Claude Sonnet 5 shares with eight other models, like the Claude Sonnet 5.6 block, includes this explanation:

```text
Dosing for children's over-the-counter medicines depends on the child's weight and the specific product. For infants and toddlers, a small error can cause real harm.
```

Claude Haiku 5.5's block has it too, with "age or weight" in place of "weight." Check only that the PR reproduces the Claude Sonnet 4.6 text exactly.